**Briefing: what one author calls the skill of agentic coding**

**Document.** "A field guide to Claude Fable 5: Finding your unknowns" appeared on claude.com on July 6, 2026, under Claude Code. It framed work with Claude Fable 5 as repeated discovery of unknowns, the gaps between what a user gives Claude and the real constraints of the job, at three points: before implementation, during it and after it.

**Main claim.** The author argues that reducing unknowns and planning for them is, in many ways, the skill of agentic coding. In the author's view the best agentic coders have relatively few unknowns: they know in detail what they want and are deeply in sync with both the codebase and the model's behaviors. They still assume that unknowns exist. The author holds that a person can get better at this skill by working with Claude.

**Risk.** Writing about Fable 5, the author calls instructing Claude a delicate balance. Given instructions that are too specific, Claude follows them even when a pivot may be more appropriate. Given instructions that are too vague, it often makes choices and assumptions drawn from industry best practices that may not suit the task. A user who has not accounted for unknowns fails in both directions.

**Remedy.** The author says Claude can speed up the discovery of unknowns for three reasons: it searches a codebase and the internet extremely quickly, it knows much more about the average topic than the user does, and it iterates from failure faster. The part that matters most, according to the author, is giving Claude context about the starting point. That means saying where one's thinking stands, disclosing one's experience with the problem and the codebase, and letting Claude work as a thought partner.